**One agent for analysts and for the platform team**

A head of research technology has analysts who already install a financial-modeling plugin in Cowork. His engineers now want that modeling to run from their workflow engine, and he worries about two versions drifting apart.

In Anthropic's anthropics/financial-services repository, the Model Builder managed-agent template has the same source as the `model-builder` Cowork plugin. The directory `managed-agent-cookbooks/model-builder` is the Managed Agent cookbook for `POST /v1/agents`, the request that the deploy script sends with the resolved config. The repository describes the arrangement as "Same agent, same skills — pick your surface." Each cookbook directory is a deploy manifest that references the canonical system prompt and skills from the matching plugin, so a single source of truth serves both. Analysts keep the plugin, and engineers deploy the cookbook.